The `thinking` parameter in a Messages API request to Claude Opus 5.6 (`claude-opus-5-6`) has two valid forms. A request can leave it out, or it can set the type to `"adaptive"`. Both forms produce the same mode, because Claude Opus 5.6 always runs adaptive thinking. In the C# and Go SDKs the field is spelled `Thinking`. The explicit form looks like this in Python:

```python
client.messages.create(
    model="claude-opus-5-6",
    max_tokens=16000,
    thinking={"type": "adaptive"},
    messages=[{"role": "user", "content": "..."}],
)
```